# Who does what: your organization, Anthropic and the end customer in Claude API user profiles

Three parties are involved when a platform serves its customers with Claude. Your organization calls the Claude API, Anthropic receives the requests, and the end customer uses Claude through your product or platform. A user profile is the record that stands for one such end customer. The tasks around it divide as follows.

| Task | Who acts | What happens |
|---|---|---|
| Creating a user profile | Your organization | You create one for each end customer. |
| Assigning the profile's ID | Anthropic | The ID is opaque and carries none of the details you entered. |
| Establishing eligibility for zero data retention (ZDR), first route | Your organization | You check which end customers are eligible. |
| Establishing ZDR eligibility, second route | The end customer | They apply to Anthropic, and you don't check them. |
| Joining an Anthropic program through your platform | Your organization | You send the end customer a link to the Verification Portal. |
| Offering Enterprise Frontier Safeguards (EFS) | Your organization | You accept the EFS terms and offer EFS to your end customers. |

The two ZDR rows matter only if you offer ZDR to end customers in promptable offerings on certain models. The application route applies when Anthropic has told you that your end customers apply to it directly.

For the program row, the Cyber Verification Program is one example. When an end customer says they want to use it through your platform, the portal link comes from you.